A survey-analysis tool paces its Claude calls using one number, how many requests it may send each minute. Some survey exports are very long, and the developer suspects that text volume has ceilings as well.

The Rate Limits API, part of the Claude Admin API, lists the limiters configured for each rate limit group. A group's `limits` field is a list of `{type, value}` pairs: `type` names the limiter and `value` is the configured limit. Limiter types include `requests_per_minute`, `input_tokens_per_minute` and `output_tokens_per_minute`. One example model group carries:

```json
"limits": [
  { "type": "requests_per_minute", "value": 4000 },
  { "type": "input_tokens_per_minute", "value": 10000000 },
  { "type": "output_tokens_per_minute", "value": 800000 }
]
```

Those figures are sample values, so the tool reads its own organization's pairs and paces against each one.